**Q: What does the code-modernization plugin do when the tests simply can't run? Any real example?**

In its Python 2 to 3 trial on beets (about 19,000 lines), Anthropic's Claude Code plugin reported the problem and did not claim a pass. No existing test could run on Python 3 yet, and the packages those tests needed were refused by the test machine's package index.

The run still yielded a finding about the kind of move involved. Only 3 files in the whole tree failed to compile on Python 3, which made the job an uplift (same technology, newer version, existing code kept) rather than a rewrite. It also extracted 21 rules for the tagging module, 4 of them critical, all about matching.